At Kwame's company, each engineer logs in to a team AWS account, while Amazon Bedrock lives in a separate account that needs its own credentials. His everyday login is perfectly valid, yet it is the wrong identity for Bedrock. A refresh-on-expiry command never helps him, because nothing has expired.

Claude Code's `awsCredentialExport` setting fits this arrangement. It is meant for an Amazon Bedrock account that requires cross-account credentials differing from those the AWS default credential provider chain would resolve. The command named in the setting runs when a session starts and again on each credential reload, whether or not the default chain's credentials are still good. By contrast, `awsAuthRefresh` runs only after Claude Code detects expired credentials. Kwame adds `awsCredentialExport` to his Claude Code settings file and points it at a command that prints the cross-account credentials as JSON.